**A withdrawn submission and how it reopens**

A withdrawn submission is a plugin submission to Anthropic's directory that the developer took out of review with **Withdraw submission** before it was ever published. It no longer appears in the developer's list, but it can be reopened. Submitting the same GitHub repository and the same path in the developer portal at claude.ai/directory/manage reopens it. The path is the folder in the repository that holds the plugin.